**Q: So Spiral by Every holds back any draft that doesn't pass a quality check? I heard users only get the ones that score well enough.**

A: Correct: only drafts that clear the bar are returned. Spiral enforces writing quality with outcomes, the Claude Managed Agents feature in which an agent works toward a rubric and a separate grader evaluates the result. Each draft is scored against a rubric of Every's editorial principles and the user's voice, and both of those are pulled from memory. Anthropic's May 19, 2026 announcement described writing quality as Spiral's core value and gave that as the reason Spiral uses outcomes.